**A `null` `reply_mode` can hide a mode chosen in Slack**

`reply_mode` reports how Claude takes part in a Slack channel, but a `null` value in the Claude Tag API (beta, Claude Enterprise organizations only) means only that the channel stores no mode. If a person chose a mode in Slack that isn't stored, such as before the channel was set up, that mode still applies. A later read of the channel can return the person's mode in place of `null`.